**Why one large schema file wastes context**

If finance, sales and marketing schemas all share one file in an Agent Skill, reading that file to answer a sales metrics question brings in finance and marketing data that Claude has no use for. Splitting the content by domain prevents this, because Claude can open the sales file alone. Fewer tokens are spent and the context holds only relevant material. Among the progressive disclosure patterns for Skills, meaning layouts in which detail loads only as needed, this one is called domain-specific organization.